A sales coordinator who sets up campaigns for several reps needs to know when she must name a person for the messages to come from. According to the contact-actions skill in the partner-built Common Room plugin for Claude, it depends on the destination. Enrollment in Apollo, HubSpot, Groove, Nooks, Outreach, Salesloft or Gong needs a sender. Zoom Engage sends as the seller by default. A Salesloft AI email task, an email a rep reviews and sends from Salesloft, needs the Salesloft user whose queue gets it. HubSpot workflows take no sender. Exports have a related rule: `export_to_crm` to Salesloft or Outreach needs the Salesloft user or Outreach mailbox who will own the people. Claude can list who is able to send by calling `commonroom_list_action_destinations` with `kind: sender`.